**Q: Our extraction pipeline puts an opening `{` in a final assistant message to nudge Claude's format. That trick works on every Claude model, right?**

It doesn't. Supplying the start of the reply yourself in the last assistant turn is called a prefilled response, and support for it ended with Claude 4.6 models and Claude Mythos Preview. A pipeline that depends on that opening brace needs another way to steer the reply before it migrates to those models or newer ones.

Treat the prefill as a migration item: find each request that ends with an assistant turn your code wrote, and replace it. Describing exactly what you want to see in the output is recommended for current Claude models in general, and Anthropic publishes guidance on migrating away from prefilled responses that covers the alternatives in detail.